**The analyst comparison and the tools behind it: MotherDuck in Claude**

MotherDuck's listing in the Claude marketplace describes what an AI assistant does once it is connected to a MotherDuck data warehouse: "Your AI assistant acts like a data analyst, exploring, validating, analyzing, and visualizing data iteratively to answer your questions." The listing also names the integration's tools. It does not tie individual tools to those four activities or prescribe an order of use, but the names show the range of what is on offer.

Consider a user who asks a question about sales figures stored in the warehouse. Five tools carry names that refer to listing or searching: `list_databases`, `list_shares`, `list_tables`, `list_columns` and `search_catalog`.

Two query tools are available as well, one called `query` and the other `query_rw`. Alongside them the integration provides a tool named `ask_docs_question`.

Visualization is the last of the four activities in the analyst comparison, and the integration's interactive visualizations are called Dives. Seven tools concern them. Four have names built from a verb and the word "dive": `save_dive`, `read_dive`, `update_dive` and `delete_dive`. The remaining three are `get_dive_guide`, `list_dives` and `share_dive_data`.

The word "iteratively" in the listing's sentence applies to the whole process, so exploring, validating, analyzing and visualizing are presented as repeated work toward an answer to the sales question.